A chief financial officer asks the company's only lawyer whether a vendor's claim letter is a real threat or a bluff. The lawyer needs an organized way to think it through before answering.

Step 3 of the `/demand-received` skill, in the litigation-legal plugin of Anthropic's claude-for-legal repository, is a merit assessment described as "Not a legal opinion — a structured read". It asks whether the alleged facts align with what the company knows and where the disconnect lies, and whether the cited provisions or statutes actually apply. It weighs the sender's story if they went to court tomorrow against the company's likely defenses. It compares damages demanded with what a court would likely award if the sender won. Finally it examines leverage and pressure: whether the sender is credibly prepared to sue, has capacity, or is a repeat-litigant adversary according to the plugin's `CLAUDE.md`.